One click doesn't send a Linked billing app to Anthropic. In the Claude Platform OAuth beta, you save pending edits on the app's tabs, start from the app's page, and work through whatever the dialog box shows: a domain to prove, a choice headed **Include your connectors**, or a checkbox for the Linked Billing Terms (the Linked Billing Beta Terms). The button that opens this dialog and the one that finishes it carry the same label, **Submit for review**.